Two colleagues at a robotics startup want a clean, separate copy of their git repository for each AI coding session. Olu lives in the terminal and has been cloning the repository by hand. Greta prefers a graphical app.

Claude Code can start a session in an isolated git worktree, a separate working directory for the same repository, from either place.

Olu uses the CLI:

```
claude --worktree
claude --worktree my_worktree
claude --worktree my_worktree --tmux
```

The first form starts a session in an isolated worktree, and the second gives that worktree a name. Adding `--tmux` launches it in its own Tmux session; Tmux is a terminal multiplexer.

Greta uses the Desktop app. She opens the Code tab and checks the worktree checkbox. Neither of them has to clone anything manually, because worktree support is native to Claude Code.